**Q: I'm trying the `openshell/` self-hosted sandbox demo from anthropics/claude-quickstarts, and `start.sh` just says `no OpenShell gateway answered`. Where do I start?**

That message means the script's `openshell sandbox list` call failed. Run `openshell status` to see why. If it prints `No gateway configured.`, the OpenShell CLI has no gateway registered, so add one:

```
openshell gateway add https://127.0.0.1:17670 --local --name openshell
```

If a gateway is registered and doesn't answer, restart it and read its log:

```
systemctl --user restart openshell-gateway   # Linux
brew services restart openshell              # macOS
```

On Linux the log is `journalctl --user -u openshell-gateway`. Restarting the gateway stops every running sandbox, so do it when no session is live.